**How far does the damage spread if one region's EFS bucket or key goes down?**

*I figured that separate user profiles meant separate storage, so only one customer would notice.*

Profiles are per customer, but storage is shared. With Enterprise Frontier Safeguards (EFS, in beta) on Claude Models on Google Cloud (Google managed), all end customers in your project use that project's bucket and encryption key for each region. When either becomes unavailable, every end customer who uses it is affected, and nobody else is. If your `us` bucket fails, for instance, all customers who use that bucket are hit together. An end customer who needs their own bucket is a special case with different onboarding.